An IT manager at a university system has little spare time but wants to compare notes with others who run Model Context Protocol (MCP) servers across a large organization. Before she commits, she needs to know how much of her calendar this would take and where people chat between calls.

The MCP Enterprise Interest Group (Enterprise IG) holds one recurring meeting, the Working Session. It takes place monthly and lasts 60 minutes. Its purposes are use case discussion, pain point cataloging and cross-group coordination. The group's Discord channel is #enterprise-ig.

Attending costs her about an hour a month, and she can contribute use cases asynchronously in Discord threads or GitHub Discussions. The sessions are protocol-focused and vendor-neutral, and they deal with enterprise deployment challenges, not introductory MCP help.